To count each customer once when working from the QuickBooks sales-by-customer summary, the rows marked as totals in their metadata type have to be removed first, ahead of any ranking or summing. The parent summary row stays. Without that step, the duplication is certain on every book using jobs or sub-customers, a description said to fit most books in the trades. Both the fix and that claim come from business-pulse, a skill in Anthropic's Small Business plugin.